To tell two kinds of Claude Code session apart, ask where the work is carried out. If it happens on cloud infrastructure, the session is a cloud session. If it happens directly on your own machine and touches the files in your local filesystem, with a phone or browser serving as a window into it, the session uses Remote Control. A person who wants to continue from another device while Claude works on local files needs Remote Control, and must keep that machine on with `claude` running.